**Q: My handler assumes `background_tasks_changed` fires first when a background task finishes, then the notification. Is that ordering safe?**

No, it is the other way round. Version 0.3.292 of the TypeScript Claude Agent SDK changed `background_tasks_changed` for a finishing background task to arrive after that task's `task_updated` and `task_notification`. When you receive `background_tasks_changed` for the finishing task, both of those have already come through.

A handler that waits for `task_notification` after seeing `background_tasks_changed` would be waiting for something it has already received. Handle `task_updated` and `task_notification` when they arrive, and treat `background_tasks_changed` as the last of the three for that task.